**At the end of my Anthropic Interviewer session I agreed to make the interview public. So it's definitely getting published, right?**

Agreeing permits publication but doesn't guarantee it. For Anthropic Interviewer sessions completed on or after September 29, 2026, Anthropic may offer participants in this consumer-product research survey tool the option to make their interview publicly available. When you choose that option, Anthropic may publish the interview to support open research and public understanding. It can also decide against sharing or publishing a given interview, for instance when the interview does not meet Anthropic's criteria. Keep in mind that publishing your interview carries risks; Anthropic has a blog post that explains these choices and those risks.